An AI agent that needs to work with the Porkbun v3 API can reach it through native tools. Those tools, among them `get_pricing`, `list_domains` and `renew_domain`, come from the official Porkbun MCP server. In the Claude marketplace, that server appears as the plugin named Porkbun, which covers domains, DNS and related services.